**Q: I'm in the Eval-Driven Agent Development workshop, and a resource that worked earlier now returns a 404. I assume it got deleted and I have to recreate it?**

Probably not. The CLAUDE.md of this workshop in anthropics/cwc-workshops says that a resource which suddenly gives a 404 probably means Claude is being run in a different terminal. The fix it gives is to load `ANTHROPIC_API_KEY` from the `.env` file.

That file exists for this situation. During setup, CLAUDE.md tells Claude to write `ANTHROPIC_API_KEY` from the environment into `.env`, in case the terminal is reopened and loses the variable. One condition applies: if an `.env` file is already there and contains a key, Claude is told not to overwrite it.